A week after submitting her museum audio-guide script generator for approval, a solo developer keeps refreshing her inbox to learn whether museums can start connecting their accounts to pay for usage.

The OAuth apps page in the Claude Console, at platform.claude.com/customers/oauth-apps, displays the status of each Linked billing app (a beta feature of Claude Platform that bills requests to a customer's linked organization). There are four values:

- **Testing**: the app hasn't been published.
- **In review**: Anthropic is reviewing the app, or a change made to it.
- **Not approved**: Anthropic looked at the app or the change and didn't approve it.
- **Active**: the app is live, and any eligible customer can link to it.

Only **Active** tells her that eligible museums in general can link. **In review** and **Not approved** can refer to a later change as well as to the first submission.